**Q: My Claude Code skill lists our API conventions. I added `context: fork` and now it returns basically nothing. Why?**

`context: fork` runs the skill in an isolated subagent, and the skill content becomes that subagent's prompt. It only makes sense for skills with explicit instructions. Your skill holds guidelines along the lines of "use these API conventions" but no task, so the subagent receives the guidelines, has no actionable prompt, and returns without meaningful output. It can't infer a task from your chat either, because it doesn't see the conversation history.

Either remove `context: fork` from a guidelines-only skill, or write a concrete task into the skill body. An instruction such as "Research $ARGUMENTS thoroughly" followed by numbered steps gives the subagent something to execute.